**Can Claude draft its own prompt for a task like extracting line items from invoices? Someone mentioned a Console tool but not its name.**

They most likely meant the prompt generator, which became available in the Developer Console on May 10, 2024. Anthropic described it as a tool that helps you guide Claude to generate high-quality prompts tailored to your specific tasks. You supply the guidance, and Claude produces the prompt text, so in your case the result would be a prompt written for invoice line-item extraction. It is distinct from the test case generation added to the Developer Console on July 9, 2024, which produced test cases for prompts.